There's room for one line of status text in a mobile app that compares home listings. While the model weighs prices and neighborhoods, the developer wants that line to say what it's doing. His current approach chops the reasoning summary down to a few words, and the fragments read poorly.

Thinking titles fit this slot. They're short titles that say what the model is working on, and Claude Sonnet 5.6 can stream them so that an interface can show progress. The setting is:

```text
display: "titles"
```

Titles take the place of the thinking summary, so the app receives them instead of the summary text that it has been trimming under `display: "summarized"`. The feature is in beta on Claude 4 and later models.